Chidi forwards incoming HTTP requests to Claude Code and wants Claude to see which path each one hit. His workaround is to glue the path onto the front of the message text.

A Claude Code channel, an MCP server that pushes events into a session, has a separate place for such details. In TypeScript, with `mcp` as the connected `Server` instance and `body` as the request text, an event is sent like this:

```ts
await mcp.notification({
  method: 'notifications/claude/channel',
  params: {
    content: body,
    meta: { path: '/', method: 'POST' },
  },
})
```

Claude receives the event as a `<channel>` tag. The `content` value fills the tag's body, and every key in `meta` turns into an attribute, as in `<channel path="/" method="POST">`. Chidi moves the path into `meta`. Channels are in research preview, and Team and Enterprise organizations must explicitly enable them.